Legal Hold in Zoom Team Chat is a group of API endpoints organized around legal hold matters. The granular OAuth scopes reference in the Zoom plugin (Anthropic's knowledge-work-plugins repository) lists every Legal Hold endpoint with an `:admin` scope only. For the matters themselves, adding one uses `team_chat:write:legal_hold_matter:admin`, updating uses `team_chat:update:legal_hold_matter:admin`, deleting uses `team_chat:delete:legal_hold_matter:admin`, and listing uses `team_chat:read:list_legal_hold_matters:admin`.